Six areas of inquiry feed the analysis when Claude is asked how to classify a worker whose engagement has not yet started. Claude is told to ask about the work itself, about control, about economics, about the intended arrangement, about which legal purposes the classification needs to serve, and about jurisdiction, which here means the place where the person will physically perform the work. This six-part intake belongs to the worker-classification skill of the employment-legal plugin in Anthropic's claude-for-legal repository.